Hallucinations can occur even in the most advanced language models, Claude included. The word refers to generated text that is factually incorrect or that does not agree with the context provided, and it can undermine the reliability of an AI-driven solution. Mitigation techniques, such as allowing uncertainty, grounding in quotes and verifying with citations, reduce hallucinations significantly, but none of them brings the problem to zero. Critical information must therefore always be validated, and that matters most when a high-stakes decision depends on it.